**Client-side fallback middleware: the limit of its thinking-block cleanup**

The client-side fallback middleware (beta) in the Claude SDKs resends a refused request to another model and marks the handover with a `fallback` block. Its history cleanup reaches thinking blocks only in turns that contain such a block, and only in C#, Go, and Java. Thinking blocks in every other turn pass through unchanged. When the fallback model can't read some of them, the Claude API drops those, so the removal takes place at the API and outside the SDK.